`after_id` and `before_id` are the pagination cursors of List Invites (`GET /v1/organizations/invites`) in the Claude API's beta organization API. A cursor is the ID of an object that marks a position in the list. When `after_id` is provided, the response holds the page of results immediately after that object. When `before_id` is provided, it holds the page immediately before that object. Both are optional strings.

```bash
curl "https://api.anthropic.com/v1/organizations/invites?after_id=invite_015gWxCN9Hfg2QhZwTK7Mdeu" \
    -H 'anthropic-version: 2026-10-21' \
    -H "Authorization: Bearer $ANTHROPIC_API_KEY"
```